Async tools in Claude Managed Agents affect how refusals show up in a session's events: later idle events can repeat a refusal. A refusal is reported by the `session.status_idle` event when a safety classifier's decline ends the turn. In a session that uses async tools, a subsequent idle event may report that same refusal again, so its presence there does not necessarily mean that a new one occurred.